"Can I switch this on for my team for a week and roll it back if people complain?" asks Wen, an Owner in a Claude Enterprise organization that has enabled HIPAA.

With the unified HIPAA configuration, the organization setting that extends Business Associate Agreement coverage across chat, Claude Code, Cowork on members' computers and several cloud features, no such trial is possible. It applies to the whole organization, and it can't be undone. Some settings turn off when it is applied, and the earlier settings aren't restored automatically.

Wen also can't apply it herself. Only the Primary Owner can do that, while Owners help prepare. If the Primary Owner finds Apply grayed out with a message to contact Anthropic Support, the organization can't apply the configuration on its own.